**Worked example: matching a database task to a Claude marketplace plugin**

Suppose a developer has a Cloud SQL for MySQL database and is looking through the Claude marketplace for a plugin that works with it. The developer also wants to know whether the plugin's listing bears a verification label. These two questions can be settled in three steps.

1. **Find the entry.** The developer opens claude.com/marketplace/plugins/cloud-sql-mysql. This is the marketplace page for the plugin named Cloud SQL MySQL.

2. **Compare the stated use with the need.** According to its listing, Cloud SQL MySQL is used to connect to a Cloud SQL for MySQL database and to interact with that database and its data. The developer's database is of exactly this type, so the stated use matches the task.

3. **Check the label.** The listing marks Cloud SQL MySQL as "Anthropic verified", which answers the second question.

The developer's notes on the result could read as follows: the plugin is Cloud SQL MySQL, it is found among the plugins in the Claude marketplace, its job is connecting to and interacting with a Cloud SQL for MySQL database and data, and its listing shows the "Anthropic verified" mark.